A developer running a novel-editing assistant on Claude notices two problems in long sessions. Some authors eventually run into the context window limit, the cap on how much the model can take in at once. Others never reach it, yet the feedback they get grows weaker as the conversation gets longer.

Compaction on Claude Platform addresses both symptoms. It summarizes older context as the context window limit approaches, which extends the effective context length of long-running conversations and tasks. It also keeps the active context small by replacing older content with a concise summary. That second effect matters because response quality degrades as a conversation grows.

To get automatic summaries in the Messages API, the developer uses threshold compaction, a beta feature. Requests carry the beta header `compact-2026-01-12` and include the `compact_20260112` strategy in `context_management.edits`.